**Lab exercise: watch the `claude-api` skill follow the task**

*Goal.* Learn what triggers the `claude-api` Agent Skill and what it brings into context. The skill gives Claude reference material for the Messages API and Claude Managed Agents (beta). Use Claude Code and an empty Python project.

**Step 1. A request that does not trigger it.** Ask for a sorting function. General programming does not activate the skill, and neither does ML/data-science work or code that imports another AI SDK such as OpenAI's.

**Step 2. An import.** Create a file containing:

```python
import anthropic
```

This import activates the skill automatically, as `@anthropic-ai/sdk` does in TypeScript/JavaScript. Two other triggers exist. One is asking Claude to build, debug, or optimize with the Claude API, an Anthropic SDK, or Managed Agents. The other is adding, modifying, or tuning a model reference or a Claude feature in a file (citations, memory, files, batch, compaction, tool use, adaptive thinking, prompt caching).

**Step 3. Vary the task.** The skill loads documentation selectively, a technique called progressive disclosure. Language, surface, and task determine the selection. Hold Python and the Messages API constant and ask for each of these:

- *A chat UI.* Relevant material: streaming implementation details for incremental display.
- *Function calling.* Relevant material: tool use concepts plus Python examples, including the beta tool runner.
- *An overnight job.* Relevant material: batch processing, which runs offline at 50 percent cost.
- *A cached system prompt.* Relevant material: stable-prefix design, breakpoint placement, and the audit for silent invalidators.

**Question.** Which of the three selectors changes if you next ask for a Managed Agent in Python? The surface changes, and the task with it, while the language stays the same.